**List RBAC Roles (Claude API, beta organization endpoint)**

List RBAC Roles is one of the beta organization endpoints in the Claude API reference. It is called with the GET method and lists the RBAC Roles in the organization. Its path ends at the `rbac_roles` collection itself, with no role ID attached, which separates it from the endpoints that act on a single role.

```
GET /v1/organizations/rbac_roles
```